**Seeing a runner crash in the Vercel sandbox demo**

If the runner (the worker program inside the Sandbox) crashes on start, `vercel logs <project>.vercel.app` is enough to see it, because the Vercel Function copies the first 30 seconds of runner output into its own log. The Sandbox's own output, the `[runner]` lines beginning with `credential=per-session token`, is under Observability -> Sandboxes in the Vercel project. To produce such output, create a session with `ant beta:sessions create`, passing `--agent`, `--environment-id` and `--initial-event`. This is how the claude-quickstarts Vercel self-hosted sandbox demo is tested.